To hold Claude at the same effort level across all requests, regardless of the reasoning hints that Apple's Foundation Models framework attaches to individual ones, pin the level when you create the model. First confirm that the model supports it. There are five levels (`low`, `medium`, `high`, `xhigh`, `max`), a `ClaudeModel` declares which of them its model takes, and some models accept none. In the Claude for Foundation Models Swift package, which is in beta, the pinning argument is `fixedEffort:`, shown here with the `.opus5_5` constant:

```swift
ClaudeLanguageModel(name: .opus5_5, auth: auth, fixedEffort: .xhigh)
```